Two analysts at a hotel-booking company are ranking the same initiatives and keep disagreeing, because one rates benefit out of ten while the other writes "pretty big", and neither records how solid the guess is.

They need fixed scales, which the roadmap-update skill in Anthropic's Product Management plugin supplies for RICE, the score calculated as (Reach x Impact x Confidence) / Effort. Impact, meaning how much an initiative moves the needle for each person reached, takes one of five values: 3 = massive, 2 = high, 1 = medium, 0.5 = low and 0.25 = minimal. Confidence, meaning how sure the team is of its reach and impact estimates, has three levels: 100% = high (backed by data), 80% = medium (some evidence) and 50% = low (gut feel).

An idea the analysts believe has high impact on instinct alone therefore gets Impact 2 and Confidence 50%.